**What do people mean by an "evaluation-first" approach to developing prompts for Claude?**

It is a systematic way to develop a prompt in which you run it through an evaluation pipeline, meaning automated testing that scores the prompt. The pipeline gives you objective metrics about the prompt's performance across a broader range of test cases than you would cover by trying it by hand once or a few times.

Those metrics then drive your changes: you score the prompt and iterate on it based on what the numbers show. That is why the approach is also described as data-driven. It needs more upfront time and testing infrastructure than manual spot checks.